Zoom's JWT App Type was deprecated in June 2023. The zoom-oauth skill in the partner-built Zoom plugin (anthropics/knowledge-work-plugins) reports that no new JWT apps can be created, and that existing ones still work but will eventually be sunset. It advises migrating to Server-to-Server (S2S) OAuth or User OAuth, with S2S OAuth named as the replacement for server-to-server automation.